**Q: I opened the Claude Cookbook latency team notebook expecting built-in task tools and found none. Where do mine go?**

None ship with it. In the Python recipe "Multi-agent teams under latency pressure and budgets", `TASK_TOOLS` and `make_task_handlers(hub)` both start empty, so out of the box the team works from the model's own knowledge. `TASK_TOOLS` lists the definitions that every agent gets. `make_task_handlers(hub)` returns `{tool name: async fn(agent, input) -> str}`, created fresh for each run, where `agent` is the caller's name, such as "lead" or "helper2". Using the recipe's `tool` definition helper:

```python
TASK_TOOLS = [
    tool(
        "lookup_record",
        "Look up one record by its key in the records system. Takes a few seconds.",
        {"key": {"type": "string"}},
        ["key"],
    )
]

def make_task_handlers(hub: Hub) -> dict:
    async def lookup_record(agent: str, args: dict) -> str:
        return await records.get(args["key"])  # your own code goes here

    return {"lookup_record": lookup_record}
```